tlog-tiles addressing governs both hash tiles (blocks of SHA-256 hashes) and entry bundles (runs of leaf entries) in the Access Transparency transparency log, a beta part of the Compliance API. It includes the `x001/234` index form used for large trees and the `.p/{width}` suffix that marks a partial tile. Errors match as well: a malformed `level`, `index` or partial-tile width returns `400`, and a position beyond the current tree size returns `404`.